**Design note: rolling out Workload Identity Federation across environments**

*Scope.* Our services that call the Claude API directly will adopt Workload Identity Federation (WIF), exchanging JWTs signed by our identity provider for short-lived Anthropic tokens.

**Provisioning.** WIF rests on three resources: an issuer that registers the provider, a service account that serves as the workload's non-human identity, and a federation rule that binds the two. For the first environment we use the Connect workload wizard on the Claude Console's Workload identity page, `platform.claude.com/keys/workload-identity`. It builds all three in a single guided flow and finishes with an end-to-end connection check. Later environments use the Admin API, which manages the same resources programmatically.

**Token lifetime.** The two paths start from different values. The wizard fills in `token_lifetime_seconds=600` along with `oauth_scope=workspace:developer`, and either may be adjusted. When an API request omits `token_lifetime_seconds`, the default is 3,600 seconds. To keep environments consistent, our scripted requests set the lifetime explicitly to 600.

**Client construction.** We follow the recommended production pattern and construct the Anthropic SDK client with no arguments, letting it find credentials in environment variables or the active profile. In Python:

```python
from anthropic import Anthropic

client = Anthropic()
```

A single container image runs in every environment, and deployment injects five variables:

- `ANTHROPIC_FEDERATION_RULE_ID`
- `ANTHROPIC_ORGANIZATION_ID`
- `ANTHROPIC_SERVICE_ACCOUNT_ID`
- `ANTHROPIC_WORKSPACE_ID`
- `ANTHROPIC_IDENTITY_TOKEN_FILE`

**Security limits.** A short-lived token limits the harm of a leak, yet federated authentication is only as strong as the provider signing the JWT, so WIF is not a complete solution by itself. The rollout therefore layers it with that provider's audit logging, conditional access and workload identity binding for defense in depth.